A development setup for Claude Managed Agents might call for a cloud environment whose network access is limited while package managers and MCP servers are allowed. In the Anthropic PHP SDK, the network settings go one level deeper than the environment type:

```php
$config = [
    'type' => 'cloud',
    'networking' => ['type' => 'limited', 'allow_package_managers' => true, 'allow_mcp_servers' => true],
];
$environment = $client->beta->environments->create(name: 'my-dev-env', config: $config);
```

The inner array that holds the `'limited'` type and both boolean flags is `'networking'`.